A bike repair shop owner senses that some regulars have drifted away but can't name them. His one attempt at a fix, an identical "we miss you" email to everyone, got little response.

The `/reactivate` command in the Claude Small Business plugin is aimed at lapsed buyers. It finds customers who have stopped buying and drafts a personal win-back message for each one. Behind it are three skills run in sequence: review-reputation, which spots customers who've gone quiet; outreach-composer, which writes emails that sound like him; and crm-autopilot, which keeps the CRM up to date. Claude asks for his decision between steps and shows the drafts before anything sends.

On a Pro, Max, Ultra, Team or Enterprise plan, he adds the plugin in Claude on the web or desktop, connects tools such as Square and Gmail, types `/`, and selects `/reactivate`.